sec-default is a built-in Claude Code mod. Mods are small TypeScript functions that hook into what Claude Code does. On Team and Enterprise plans, and on any machine with managed settings, sec-default loads first. Anthropic says it is designed to stop mods that users install from doing risky things, such as overriding permission deny rules.